**Running an OAuth flow inside an MCP App's UI**

An MCP App whose interface carries out its own OAuth flow has a specific requirement in Claude: the conversations that display it must share a single sandbox origin. The sandbox here is the frame in which Claude, as the host, renders the HTML that the MCP server provides for a tool. The setting that gives conversations that common origin is `ui.domain`.